A conference app uploads each event's program so that attendees can ask Claude about sessions. Programs are useless once the event ends. The developer wants some to lapse after ten minutes for a demo, others after a week, and one after six months.

The Claude Files API has an upload parameter for this, `expires_in_seconds`. It takes a whole number of seconds, counted from the upload, from 3,600 (1 hour) to 7,776,000 (90 days). A week, 604,800 seconds, is in range. Ten minutes is too short and six months is too long.

The value can't be changed later, so the developer should allow for a postponed event when choosing it. With the Anthropic Python SDK 0.124.0 or later:

```python
import anthropic
from pathlib import Path

client = anthropic.Anthropic()
program = client.files.upload(
    file=Path("program.pdf"),
    expires_in_seconds=604800,
)
```